**Where inside the MCP tunnel container does our forward proxy's root certificate go, and with what permissions?**

It goes in `/etc/ssl/certs/`, with mode 644. For a Claude Enterprise MCP tunnel behind a TLS-intercepting forward proxy, a four-line Dockerfile does the copy:

```dockerfile
# check=skip=InvalidDefaultArgInFrom
ARG IMAGE
FROM ${IMAGE}
COPY --chmod=644 forward-proxy-ca.crt /etc/ssl/certs/forward-proxy-ca.crt
```

Create it in the directory that holds `forward-proxy-ca.crt`, the forward proxy's certificate authority (CA) certificate. The base image arrives through the `IMAGE` build argument, so the file serves for `tunnel-gateway` and for `tunnel-client`. An image built this way lets the forward proxy read tokens, so apply it only to the images your inspection choice calls for.